**Q: I'm parsing responses from the Claude Messages API. Do the browser actions like navigate and new_tab each come back in a different structure?**

No, the outer structure is the same. `BrowserMiddleClickToolUseBlock`, `BrowserMouseMoveToolUseBlock`, `BrowserNavigateToolUseBlock`, `BrowserNewTabToolUseBlock` and `BrowserReadConsoleToolUseBlock` each carry six fields:

- `type`, which is `"tool_use"` (also its default)
- `id`, a string matching `^[a-zA-Z0-9_-]+$`
- `caller`, of type `ToolUseCaller`
- `input`, whose type depends on the action
- `name`, a fixed value for each block type
- `toolset_name`, which is `"browser"`

The action-specific parts are `name` and `input`. A `BrowserNavigateToolUseBlock` has `name: "navigate"` and a `BrowserNavigateInput`, while a `BrowserNewTabToolUseBlock` has `name: "new_tab"` and a `BrowserNewTabInput`.